**Checking a metric against the team's own definition**

A charted number may include records that a team normally leaves out, or omit some that it normally counts. The way to find out is to read the query posted beside the chart, which shows the inclusions and the exclusions. When the counting differs from the team's method, a reply in the thread is the next step. This review applies to data warehouse charts posted by Claude Tag, which supplies the query along with the chart.